**I added some files to the imported duplicate myself, using the Files row on its page. I heard files stay behind in a merge. Does that include mine?**

No, files that you added yourself are treated differently. In Claude Desktop 20.3155.0 or later, running in third-party (3P) mode, the folder holding the files that you added under **Files** on the duplicate's page does move to your existing project when you choose **Merge into existing**. What you heard applies to the files that the import brought for the duplicate. Those stay in the duplicate's folder, which is in `~/Claude/Projects` by default.